A session with async tools (beta) in Claude Managed Agents gives the agent a wait-and-act cycle. The agent calls tools through short scripts, and it waits until one of three things happens: a script gives output, a script ends, or a message arrives. At that point it has three options as well. It can respond, it can start more scripts, or it can go back to waiting.